**Fees are the touchy part of our pricing. Does any Claude for commerce example show how to display them and keep them intact through price changes?**

Two examples in the open-source Claude for commerce blueprint do, both over fictional data. The telecom storefront has server-authored fee disclosures, alongside account context and a plan matrix. Its merchant portal has protected regulated fees, plan mix, and price moves that state the lines affected. The entertainment storefront has all-in fee disclosures, plus timed holds, waitlists, transfers, and a venue map. Its merchant portal offers fee-preserving price moves, event pacing, and hold releases that add real capacity. Telecom is the closer match if you sell plans, and entertainment if you sell events.